Every few hours, a film archive's backend sends the agent a short keep-alive note, yet a helper agent's eight-hour restoration job still comes back empty. The archive runs Claude Managed Agents on Claude Platform on AWS with async tools (beta, header `managed-agents-2026-04-01`).

The job is an MCP Task, a long-running MCP call. On Claude Platform on AWS, a session requires reauthentication 6 hours after the last user event. If that happens before the task ends, the session goes idle with an error and the script doesn't get the result. Sending a `user.message` in time is the right precaution, but that message doesn't reauthenticate a subagent's thread.

The fix is to move the restoration call from the subagent to the primary thread and keep sending a `user.message` before each 6-hour mark.